The head of tax at a manufacturing company hears that her outside advisers at KPMG have added an AI model to the system they use to deliver tax work, and she wants to know what it is called and what changed. In an Anthropic interview dated November 23, 2026, KPMG's Todd Lohr explained that the firm's tax business runs on Digital Gateway, which KPMG sees as a market-leading platform for delivering its services. Claude had been integrated into that platform, and KPMG introduced the result as Digital Gateway Powered by Claude. According to Lohr, it brings frontier AI directly into how KPMG works and delivers for clients "with greater intelligence, speed, and scale."